Marta runs operations for a small online furniture shop. Every morning she opens a terminal, starts her order-reporting agent by hand, points it at the right environment, supplies credentials and pastes the same opening instruction. She wants all of that stored once so the agent can run without her.

In Claude Managed Agents, the object that holds this setup is a deployment. A deployment is a configured instance of an agent, and it binds the agent to everything needed for autonomous operation: an environment, credentials, initial events and an optional schedule. Marta's pasted instruction becomes an initial event, and her morning routine becomes a schedule. The schedule is optional, so a deployment without one is manual-only. In the Claude API the object is `BetaManagedAgentsDeployment`, with `"type": "deployment"` and an ID such as `depl_011CZkZcDH3vPqd7xnEfwTai`.